**Project file 404s in the Compliance API, yet it's still in the project. How?**

*We cached a `claude_proj_file_...` ID last week, assuming file IDs never change. Now we get `No file is found with the provided id.`*

IDs of that kind do change. A `claude_proj_file_...` file receives a new ID every time it is saved. If someone saved the file after you cached the ID, the old value usually returns this 404 `not_found_error` although the file still exists.

Get the current ID by listing the project's attachments:

```text
GET /v1/compliance/apps/projects/{project_id}/attachments
```

Retry with the ID from that list. The same message also appears when a file was deleted or doesn't exist in an organization your key can read, so check the attachments before deciding the file is gone.